A Kubernetes operator has been copying AWS keys into a cluster secret by hand so that the Claude apps gateway can reach Amazon Bedrock. She wants the pod to get its access from a role instead.

On EKS, the gateway supports IRSA, which ties an IAM role to a service account. She creates a role with the Bedrock policy (`bedrock:InvokeModel` and `bedrock:InvokeModelWithResponseStream` on inference-profile and foundation-model ARNs, `bedrock:CountTokens` on foundation-model ARNs). Its trust policy is for the cluster's OIDC provider, scoped to the gateway's service account, which she then annotates:

```yaml
eks.amazonaws.com/role-arn: arn:aws:iam::<acct>:role/claude-gateway
```

On ECS or EC2, the role is attached to the task definition or instance profile instead. In each case, `auth: {}` on the `provider: bedrock` upstream in `gateway.yaml` picks up the role.